List Memory Versions is a beta endpoint of the Claude API on Amazon Bedrock that returns the version history of one memory store, newest version first. It takes a GET request at this URL:

```
https://bedrock.$AWS_REGION.amazonaws.com/anthropic/v1/memory_stores/$MEMORY_STORE_ID/memory_versions
```

Two values are filled in by the caller. `$AWS_REGION` is the AWS region, which forms part of the host name. `$MEMORY_STORE_ID` is the ID of the memory store (a `memstore_...` value), which is the endpoint's single path parameter, `memory_store_id`.